**When the previous Agent Proxy files can be cleaned up**

Cleanup after a proxy update waits for one event: a session on a runner working through the updated proxy. Before that has happened, two things must not be deleted from disk, the Claude Code version that was in use earlier and the older proxy version. An operator who has just updated and restarted a self-hosted Agent Proxy should therefore see a real session succeed before removing either one.